**Is there an `ant` command for rotating environment keys I made by hand? I couldn't spot one. We self-host Claude Managed Agents on Kubernetes.**

The tool for this job is `cma-server-admin`, the admin CLI at the top of the self-hosted Claude Managed Agents release archive. The Helm charts renew only the environment key that they created, so you replace any key that you created for your own workers with this CLI. Three subcommands cover it:

- `mint-key` creates a new key for the same environment.
- `list-keys` lets you find the old key's ID.
- `revoke-key` revokes a key by that ID.

Mint first, move your workers to the new key, and revoke the old one last. A worker still using a revoked key gets a `401` error and gives up the session it was serving.